A video-rendering service lets an agent request jobs that the service's own workers carry out. The client loop looks for outstanding requests only after the agent comes to a stop. Since the developer adopted async tools, some requests have gone unanswered.

In Claude Managed Agents, `session.status_idle` is the event that says the agent has stopped and awaits input, and one of its causes is being blocked on a `user.custom_tool_result` or a `user.tool_confirmation`. With async tools, however, a call can be waiting on the client with no idle event at all. Idle is therefore not the only situation in which the client owes a response.

The loop should react to the tool events themselves. When `agent.custom_tool_use` arrives, it reads `evaluated_permission` to see whether to run the call and send `user.custom_tool_result`, without waiting for `session.status_idle`.